In the `handbook-updates` skill of Anthropic's employment-legal plugin, step 4 covers state supplement impact. For each state supplement listed in `~/.claude/plugins/config/claude-for-legal/employment-legal/CLAUDE.md`, Claude is told to ask three questions. Does this supplement modify the handbook section being changed? Does the change make the supplement obsolete, wrong or incomplete? Does the change create a need for a new supplement in a state that didn't need one before?